A genealogy website matches family stories to archive entries by meaning. Its new developer finds a credential in the deployment settings, issued by the vendor's own platform, while the current setup instructions talk about a MongoDB account and the host `ai.mongodb.com`. He assumes it is all the same key.

There are two kinds. Voyage AI, a provider of embeddings (vectors that represent text), is a MongoDB offering that Claude developers can use because Anthropic has no embedding model. A model API key is created in a MongoDB Atlas project and works with `ai.mongodb.com`, or with a geography's endpoint if the key is scoped to one. A key issued by the Voyage AI platform is a different credential.

For an application holding the second kind, the MongoDB documentation has a guide titled "Migrate your applications to use the Atlas Embedding and Reranking API." The developer should follow it.